**Q: Kustomize user here. The certificate renewal steps for Claude Enterprise MCP tunnels come in Helm and Docker Compose flavors. Which do I follow?**

Follow the Helm instructions wherever your tool has none of its own. That rule covers `kubectl apply`, including Kustomize, and Argo CD too.

A few other defaults hold throughout the renewal steps unless a step says otherwise:

- Helm commands use `values.yaml` and the name `mcp-tunnel`.
- Docker Compose commands run in the install's deployment directory.
- An install that was given another install name uses that name in place of `mcp-tunnel` in every step and command, including related procedures the steps send you to.

So if your install carries a different name, swap it in before running a command that contains `kubectl -n mcp-tunnel`.